Kwame's Model Context Protocol (MCP) client for a travel agency notices that a booking job is waiting for input, but it finds no question to show the agent. He has searched the status response for a prompt and found only a status and some metadata.

That matches the persistent workflow example in MCP proposal SEP-2322 (created 2026-02-03). The `tasks/get` response for a task reports `"status": "input_required"` but does not contain the input requests. To discover what is needed, the client calls `tasks/result` with the `taskId`:

```json
{
  "jsonrpc": "2.0",
  "id": 3,
  "method": "tasks/result",
  "params": {
    "taskId": "echo_dc792e24-01b5-4c0a-abcb-0559848ca3c5"
  }
}
```

The server's reply to that call holds the `inputRequests` field Kwame was looking for. SEP-2322 has Final status and is a historical record, so the current MCP specification governs any later changes.